**Q: I look after our PlanetScale bill and infrastructure choices more than the data itself. Does the PlanetScale connector for Claude have anything for me?**

Four of its tools deal with regions, cluster sizes and billing. On the infrastructure side, `planetscale_list_regions_for_organization` lists regions for an organization, and `planetscale_list_cluster_size_skus` lists cluster size SKUs. For billing, `planetscale_list_invoices` lists invoices, while `planetscale_get_invoice_line_items` retrieves the line items on an invoice. All four are list or get tools. They appear in the connector's Claude marketplace listing beside the tools for organizations, databases, branches, schema, queries, Insights data and documentation search. The connector itself provides authenticated access to a user's Postgres and MySQL databases on PlanetScale.